**Annotated trace: one afternoon of a report-writing session**

This trace follows a publishing tool that drives a Claude Managed Agents session (beta, `anthropic-beta: managed-agents-2026-04-01`). It shows what the tool sent and what it kept from the replies.

**Step 1, a user turn.** Events go out in the SendEvents body, an object whose `events` array holds them:

```json
{"events": [{"type": "user.message", "content": [{"type": "text", "text": "Use last quarter's figures."}]}]}
```

A `system.message` would ride in the identical envelope with only `type` changed, provided the agent's primary model supports that event. This tool did not need one.

**Step 2, a goal.** The tool defined an outcome and put the task in `description`:

```json
{
  "type": "user.define_outcome",
  "description": "Write a two-page summary of library visits",
  "rubric": { "type": "file", "file_id": "file_01..." }
}
```

The echoed copy came back with `outcome_id` and `processed_at`, and the tool stored both with the job.

**Step 3, a tool answer.** The agent called a custom tool, meaning one whose output the application provides. The reply names the tool use it answers in `custom_tool_use_id`:

```json
{
  "type": "user.custom_tool_result",
  "custom_tool_use_id": "sevt_abc123",
  "content": [{ "type": "text", "text": "Visits last quarter: 4,180" }],
  "is_error": false
}
```

**Step 4, a failure.** A later request returned an error body with the top-level field `"request_id": "req_011CRv1W3XQ8XpFikNYG7RnE"`. The developer quoted it in the issue report, since that value lets Anthropic trace the request end-to-end.

Three identifiers appear in the trace and are not interchangeable: `outcome_id` arrives with the echoed outcome, `custom_tool_use_id` links a result to its tool use, and `request_id` belongs in reports to Anthropic.